**What state does the chatbot class in the Python MCP client tutorial keep, and how does Claude remember what I asked earlier?**

The `MCPClient` class in the Model Context Protocol (MCP) tutorial, docs version 2026-07-28, holds the connection and the conversation:

```python
class MCPClient:
    def __init__(self):
        self.client: Client | None = None
        self.exit_stack = AsyncExitStack()
        self._anthropic: Anthropic | None = None
        self.tools: list[dict] = []
        self.messages: list[dict] = []

    @property
    def anthropic(self) -> Anthropic:
        if self._anthropic is None:
            self._anthropic = Anthropic(api_key=os.getenv("ANTHROPIC_API_KEY"))
        return self._anthropic
```

`client` is the server connection, starting as `None`, alongside an `AsyncExitStack` and a `tools` list. The `messages` list stores the conversation, which lets Claude answer follow-up questions. The Anthropic client is created lazily: the `anthropic` property builds it the first time it is needed.